How long can a list of permitted or forbidden hosts get before an agent's toolset can no longer take it? The answer is 64 domains, measured for each list separately and not across the whole toolset. The limit covers both `allowed_domains` and `blocked_domains` on the `web_search` and `web_fetch` entries in Claude Managed Agents, where domain restrictions are in Beta. A list brought over from the Messages API should be counted first, because this cap is a Managed Agents difference.